Priya maintains a billing service in the Claude Code VS Code extension. Her reporting tool takes a long time to export invoices, and she wants Claude to keep refactoring in the meantime.

MCP tasks fit this need. An MCP task is a long job that a Model Context Protocol (MCP) server runs itself, and Claude's tool call returns once the server accepts it. Tasks can work in the VS Code extension and in local desktop app sessions under two conditions: Claude Code v2.1.331 or later, and a session that fetches feature flags. Fetching is off, for example, on Amazon Bedrock or with telemetry turned off.

A colleague who reaches the tool through a claude.ai connector in the desktop app also needs Claude Desktop v18.57950.2 or later. The server must support tasks on protocol revision 2026-07-28, and it decides on each call whether to start one.